**SCIM group sync and nested groups**

SCIM group sync, which brings identity provider groups into a Claude Enterprise organization, supports direct group memberships only. If the provider nests groups inside other groups, those relationships are ignored when memberships are pushed, and only direct members appear in Claude. Some providers flatten nested memberships before pushing them, which makes members of child groups show up as direct members. Admins should check their provider's SCIM behavior to confirm which case applies.